The NIH/FDA protocol template in Anthropic's Clinical Trial Protocol skill includes a note in Section 5.5 about when the regulations protecting vulnerable populations take effect. They apply if any participants are members of a designated population, even if that group is not the trial's target population. The template illustrates this with a participant who becomes a prisoner during the study, prisoners being one of the vulnerable groups it lists.